**Planning an agent on Foundry or Google managed hosting**

Agent work suits adaptive thinking, since Claude can reason before a first tool call, after any result, or not at all. A builder on either Microsoft Foundry host (Anthropic or Azure) or on Claude Models on Google Cloud (Google managed) might look for Managed Agents to get it, but those three platforms show no Managed Agents entry for adaptive thinking. The API that each of them marks "Available" for the feature is the Messages API.